A backend lead at a logistics startup has been told to replace the company's login provider this quarter and wants help from Claude that already knows the destination system. She searches the Claude marketplace and finds the Descope plugin, filed under Engineering, APIs and Code. It is a bundle of Descope authentication skills. The listing describes its scope as integration, migration from Auth0, Okta, WorkOS, Stytch, PingOne, Frontegg and FusionAuth, Terraform, FGA authorization schemas, security review, BYOS ("Bring Your Own Screen") custom UI, and Descope flows. Her company currently runs on Stytch, which is among the named migration sources, so the plugin's stated coverage matches her project. She installs it with the "Add to Claude" button on the listing.